# Questions and answers: Covered Models across platforms

**What makes a Claude model a Covered Model?**
Anthropic designates it as one. The designation means that 30-day data retention is required, except for organizations that qualify to use the model with zero data retention (ZDR).

**Which models carry the designation?**
Three versions of Claude Fable (5, 5.1, and 5.2), three versions of Claude Mythos (5, 5.1, and 5.2), and Claude Opus 5.6.

**Does the requirement disappear on a cloud platform?**
No. It follows Covered Models to every place that offers them. What changes is who holds the retained data.

**Who holds it?**
For the Claude API, which here includes Claude Platform on AWS, Anthropic handles it. For Amazon Bedrock and Google Cloud's Agent Platform, it stays inside your cloud provider's environment, and the steps for enabling retention are in that platform's documentation. The two AWS offerings therefore fall on different sides of this line.

**Does a legacy zero data retention (Legacy ZDR) arrangement allow these models automatically?**
It doesn't. The listed Fable and Mythos versions need express authorization from Anthropic before they are available under Legacy ZDR. Claude Opus 5.6 follows a different rule, based on whether the organization is eligible.

**Is there an application for using them without retention?**
An organization that already holds Legacy ZDR can apply for a data retention exemption, which concerns internal use of supported Covered Models under that arrangement. Three platforms fall within the application: the Claude API, Claude Platform on AWS, and Claude Models on Google Cloud (Anthropic managed).